**Q: I've searched our admin settings for a toggle that disables Claude's secure sign-in form and found nothing. Where is it?**

There isn't one. The secure sign-in form, which Claude may use to ask users for their sign-in details while it browses, has no setting of its own on Team and Enterprise plans. It follows the browser settings. If you turn off the built-in browser in Claude Desktop, Claude can't request the form for that browser, and turning off Claude in Chrome has the same effect for the extension.

A platform condition applies as well: for tasks started on claude.ai or in the Claude app, the form needs Claude Desktop on macOS or Windows.